SEP-991, the Model Context Protocol proposal created on 2025-07-07, gives best practices for authorization servers that accept OAuth Client ID Metadata Documents, meaning client IDs that are HTTPS URLs pointing to JSON metadata. The server should fetch client metadata only after it has authenticated the user. It should implement rate limiting on outbound metadata fetches, and it should log metadata fetch failures for monitoring. SEP-991 has Final status and records the design as accepted, without reflecting later protocol changes.